Claude Desktop has two parts, `claude` and `code`, and on third-party (3P) deployments `WebSearch` or `WebFetch` can be blocked in just one of them. No other tool allows this; the rest are blocked everywhere. The scoping comes from the optional `surfaces` array, set beside the required `tool` string in a `disabledBuiltinTools` entry, and omitting it covers both parts. Older versions skip such an entry, so its tool stays on, and they disable all tools when the list holds nothing but entries with surfaces. One plain entry prevents that, for example the unused name `mcp__none__none`.

```json
{ "tool": "WebFetch", "surfaces": ["claude"] }
```